**`find` on the `$.ui.mount` handle**

`find` searches the drawing that `$.ui.mount` produced in a Claude Code mod test. It accepts a `key`, or a `type` with `text`, and returns the first matching element as `{ type, props, children }`. When nothing matches, the result is `undefined`. The `text` value can be a string or a regular expression. In this TypeScript, `ui` is the handle from `$.ui.mount`.

```typescript
await ui.find({ key: 'more' })
await ui.find({ type: 'Text', text: 'Count: 2' })
expect(await ui.find({ type: 'Text', text: /^Count: \d+$/ })).toBeDefined()
```